**Getting past the limits of step-by-step chat**

Chatting with an AI has a built-in ceiling on time saved: each step waits for the user's direction, so the benefit lasts only as long as that person is present. The alternative is to delegate an entire workflow and learn to judge whether the output is trustworthy, for example with a tested skill that performs part of the job as the scientist would. AI Fluency for Scientists, a beta course on Claude Academy, teaches this under the heading "Learn to work agentically."